Dmitri pre-approved a plugin tool for his accounting team, yet some colleagues still get asked every time.

For Claude Desktop v6.28899.2 (2026-11-19), administrators were warned that an `allow` in `managedMcpServers[].toolPolicy` or `orgPluginSettings[].tools[].permission` can still leave the prompt on a plugin's MCP server that Claude Code runs. Dmitri has three things to check.

First, if `allowedPluginMcpServers` or `deniedPluginMcpServers` is set, or `isLocalDevMcpEnabled` is `false`, a computer's own Claude Code managed settings must contain no MCP server settings and must include this, or the prompt stays:

```json
{
  "parentSettingsBehavior": "merge"
}
```

Second, the prompt stays in tasks that were running when those two lists changed. Third, it stays while a served change to those two lists, or a served policy that doesn't allow the tool, waits for a relaunch, so affected colleagues may simply need to relaunch the app.